A DevOps engineer's build system already has an OIDC identity from outside Anthropic, and he would like that identity to be what earns the pipeline access to the Claude API. The piece that does this is a federation rule, part of workload identity federation and represented in the API as a `FederationRule` object.

A `FederationRule` is an authorization rule that binds an external OIDC identity to Anthropic. At token exchange it evaluates its match conditions, held in the `match` object, and mints an OAuth access token for the resolved target, such as a service account given in `target`. The token is scoped to a single workspace where the rule is enabled. When the pipeline is retired, `POST /v1/organizations/federation_rules/{federation_rule_id}/archive` stops exchange through the rule and returns the `FederationRule` object.